A team building a browser-automation agent for online shops reuses its standard container template for customer sandboxes. The template mounts an identity token and can reach the cloud metadata server, as the team's own services do.

Both must be removed when the agent runs on behalf of a customer under Linked billing, the beta Claude Platform OAuth feature that bills Claude usage to a linked customer. The sandbox should have no mounted identity token and no route to a cloud metadata server.

Either one could let sandbox code obtain a JWT. If that JWT matches the app's client authentication, which is how the app proves its identity when it refreshes tokens, or matches one of the team's federation rules, the code could authenticate as the app or as one of its service accounts. The customer's access token, in contrast, can bill only that customer.